An unsolicited auto-reply going out to every contact who texts the Mac is the cost of the `pairing` policy in the iMessage plugin for Claude Code, which works from the user's personal `chat.db`. Capturing sender IDs is not needed in return, since users already know the numbers and emails they would let in. For those reasons the advice "Build the allowlist — don't pair" heads part of the plugin's `/imessage:configure` skill.